`/v1/organizations/service_accounts/{service_account_id}` and `/v1/organizations/federation_issuers/{issuer_id}` are the Admin API paths for one Workload Identity Federation service account and one federation issuer on Claude Platform. On either path, `GET` reads the resource and `POST` updates it. A service account (`svac_...`) is the non-human identity that a federated token acts as, and an issuer (`fdis_...`) registers an OIDC identity provider. Requests need the API version header and an `org:admin` bearer token.